**What the toolset definition overhead pays for**

Toolset definition overhead is the input token count that a request gains by declaring the browser use tool:

```json
{ "type": "browser_toolset_20260801" }
```

It pays for the definitions of the member tools, such as `navigate` and `read_page`, and for the tool use system prompt. With the default members it comes to about 6,600 input tokens. Turning on all four optional members raises it by about 880 tokens, while disabling members through the entry's `configs` field lowers it.